**An unrecognized CA on an MCP tunnel**

Suppose the fingerprint comparison on a Claude Enterprise MCP tunnel turns up a certificate authority that no one recognizes. It might be an older CA still served by an install, so that possibility gets checked first. If the entry has no explanation afterward, revoking it is not enough: respond to the tunnel as compromised too, whether or not the Owner revoked the CA. The first check is part of the procedure named Revoke an unused certificate, which you carry out with an Owner.